`/client-comms-log`, the client communications skill in the legal-clinic plugin of Anthropic's anthropics/claude-for-legal repository, declares this argument hint:

```
[case-id] [--add (default) | --read | --summary | --patterns]
```

The case ID is required, and the skill instructs Claude to prompt the user for it when it has not been supplied. The flag picks one of four modes. Leaving the flag off selects `--add`, the mode that logs a new entry.